**Reading the end of a response when the advisor tool is in play**

Claude's advisor tool (beta, header `advisor-tool-2026-03-01`) lets the executor, the model doing the task, consult a higher-intelligence advisor model mid-generation. In the Messages API it sits in the same `tools` array as everything else, as in this Python definition:

```python
tools = [
    {
        "type": "web_search_20250305",
        "name": "web_search",
        "max_uses": 5,
    },
    {
        "type": "advisor_20260301",
        "name": "advisor",
        "model": "claude-opus-5-6",
    },
    {
        "name": "run_bash",
        "description": "Run a bash command",
        "input_schema": {
            "type": "object",
            "properties": {"command": {"type": "string"}},
        },
    },
]
```

Web search (limited here to five uses) and the advisor run on the server, while `run_bash` runs in your application. One executor turn can use all three, and the advisor's plan can shape which tool comes next. If a response ends before an advisor call has produced its result, `stop_reason` tells you what the API is waiting for.

| What the response contains | `stop_reason` | When the advisor runs |
| --- | --- | --- |
| An advisor `server_tool_use` block without a result, and no client `tool_use` block awaiting you | `"pause_turn"` | On resumption |
| A pending advisor call plus a `tool_use` block for `run_bash` | `"tool_use"` | At the start of your next request, after you send the `tool_result` blocks |

The deciding question is whether one of your own tools needs an answer in that turn. A dangling advisor call yields `"pause_turn"` only when nothing client-side is outstanding. Once the executor has also asked for `run_bash`, execute the command and return its `tool_result`; the advisor call then runs as that request begins. A loop that detects pending advice only by looking for `"pause_turn"` would overlook the second row.